A year ago, Fatima saved a PDF of the agreement covering her MCP server's listing with Anthropic, and she assumes it stays binding as saved until an email asks her to accept something new. The Anthropic Software Directory Terms work differently. Anthropic reserves the right to modify the terms at any time without prior notice, so a message may never arrive ahead of a change. Acceptance happens through conduct: continuing to submit or maintain software in one or more Directories (Anthropic's directories, repositories, surfaces, and similar offerings) after a change constitutes acceptance of the revised terms. Fatima does not need to submit anything new for this to apply, since maintaining her existing server in a Directory is enough. Her saved copy may be outdated, so the current published terms are the version to check.